The "Auto model" page in Analytics is where an organization tracks use of the model router in unified Claude, a beta feature for Enterprise plans. To open it, go to Analytics and select "Auto model" in the sidebar. Usage and cost data can take up to a couple of days to show up after Auto is turned on. Analytics for Auto isn't available for some organizations.